A research librarian complains that Claude won't look back through her earlier conversations at the university, and she is sure she enabled that. The workspace administrator wants to see what was stored.

He can read `claude_user_settings_updated` activities from the Compliance API endpoint `GET /v1/compliance/activities`. A `past_chat_search_enabled` entry in `updates` records a change to the user's own past-chat search setting, which lets Claude search and reference their past chats. It applies to the organization that the event names, and such changes are recorded when the setting is saved for one organization. `current_value` and `previous_value` are optional booleans or null.

A missing or null value means she has no on or off stored for that organization, so a default applies. The feature can also stay unavailable there regardless, so a `current_value` of `true` doesn't prove she can use it.